At an event-ticketing company, several support agents run in separate self-hosted sandboxes and share notes on venue changes. The developer wants one agent's update to go stale for less time in the others.

Claude Managed Agents (beta) exposes this through an `EnvironmentWorker` option, `memory_sync_interval`. It sets the shortest time allowed between two syncs of a memory store while a session runs. The default is 15 seconds, and the lowest accepted value is 5 seconds.

Names and units differ by SDK, so ten seconds is written three ways. Python uses `memory_sync_interval` with `10`. TypeScript uses `memorySyncIntervalMs` with `10_000`. Go uses `MemorySyncInterval` with `10 * time.Second`.

Lowering the value shrinks the window in which another session sees outdated memories, and the price is more requests to the memory store. The `ant` CLI worker cannot be tuned this way, since it always uses the default.